**"Custom header" for API key connectors**

"Custom header" is the Send as choice for sending an API key in a header that Claude doesn't list. It applies when adding a custom connector, Claude's link to a remote MCP (Model Context Protocol) server, with the "API key" sign-in method, on Pro and Max plans or as an owner on Team and Enterprise plans. The header name has to be approved. If it isn't, an error appears when you click "Add," and you can contact Support to request approval.